**Incident note: two bugs in a chargeback script**

A finance script called the cost endpoint of the Usage and Cost Analytics API to split spending among teams. It used the beta project and project tag parameters (beta header `analytics-usage-cost-2026-08-24`), which the usage endpoint accepts too.

**What the script sent.** The first request asked for a row per tag value, and the second drilled into one project:

```
group_by[]=tags.claude_project[costcenter]
claude_project_ids[]=claude_proj_...
```

In the first line, `costcenter` is the organization's own tag key, while `claude_project` is fixed text that stays as written.

**Bug 1: every tag value read as missing.** An admin had created the key as `CostCenter`. The request succeeded, because a report request treats keys as case-insensitive. Rows, however, show the key as it's stored, and the script looked for `costcenter`. The fix was to read rows with `CostCenter`. The team confirmed the stored spelling by listing tag keys with an Enterprise Admin API key that has the `read:project_tags` scope. They also rechecked their filter values, which are case-sensitive.

**Bug 2: one project's filter was incomplete.** `claude_project_ids[]` limits a report to the projects that the request names. The project in question had been upgraded, and an upgraded project needs an entry for each of its IDs. The script sent only one. It now sends all of them:

```
claude_project_ids[]=<first ID>
claude_project_ids[]=<second ID>
```

**Follow-up.** The script now also runs `group_by[]=claude_project_id`, which returns one row for each project. The `claude_project_id` on those rows is a valid ID to use in the project filter.